`remote-api-webhooks` is a skill in the Remote.com plugin for Claude that covers receiving and verifying Remote.com webhooks in an integration. It is used when subscribing to events, which is done with this request:

```
POST /v1/webhook-callbacks
```

The skill also applies to building a receiver for the webhooks and to verifying the `X-Remote-Signature` HMAC.